The `confirm` callback of the Anthropic TypeScript SDK's beta computer toolset has a limited view: it receives the tool and its input, but it cannot see what a click accomplishes on the screen. A `left_click` arrives as a coordinate, with no indication of the button beneath it. When the desktop has applications able to send, pay or delete, route clicks to a person for approval as well.

```ts
// inside confirm(ctx); askUser is your own prompt, shown is the escaped input
if (ctx.member === 'left_click') return askUser(`Allow ${ctx.member}?\n${shown}`);
```